An associate dean keeps hearing the same complaint from clinic clients each September: nobody returned my call, and the new student asked me things I had already answered. She wants to understand the cause.

The `/semester-handoff` skill in Anthropic's legal-clinic plugin (anthropics/claude-for-legal on GitHub) states its rationale in these terms. Clinics, it says, lose their entire workforce every semester and rebuild. Without handoff memos, "case knowledge walks out the door with the student," and the newcomer starts from the case file and intake summary, which the skill calls "never enough." By its account, two weeks are wasted re-learning the case. The client experiences this as a regression: calls go unanswered while the student catches up, and answered questions get asked again. The skill responds by writing a memo for every active case with what the next student needs to know.